**Checking a task, starting a run, filling a field**

Checking where a task stands, looking back through run history, or pulling up the details of a workflow are lookups that a team can make from Claude. Going further, a user can trigger a new run, update form fields and complete tasks. According to its listing on the Claude marketplace, the integration that handles all six of these jobs is the one for Process Street.